The person who created a log-cleanup agent for a hosting company finds it stopped, though no teammate touched it, and his own attempt to restart it isn't permitted. The cause is an automatic pause from risk detection on the company's self-hosted Claude Managed Agents server. Lifting that kind of pause is reserved for administrators, so being the agent's creator isn't enough.

An administrator who looks in the server's console should search for **Resume**, which is the console's word for unpausing. The API equivalent is a `POST` to `$ANTHROPIC_BASE_URL/v1/agents/{agent_id}/unpause`, and the server API key counts as an administrator. The result may be short-lived, because the following risk check can put the agent back into a pause.